Lucia runs monitoring for a recruiting platform. Her dashboard shows only "400" whenever a file lookup against the Claude API fails, and a colleague has proposed searching the raw response text for keywords to guess the cause. She would prefer one dependable place to read.

For the Files API's Get File Metadata endpoint, `GET /v1/files/{file_id}`, that place is the response body. The specific error code is the value of `error.details.error_code`: the `error_code` key, inside `details`, inside `error`. A failure reported as `cmek_key_disabled`, for instance, carries that exact string at that path.

Lucia parses the JSON body and labels her alerts with the value found there. The endpoint's other specific codes, `claude_code_key_creator_not_member`, `cmek_key_network_blocked` and `organization_on_hold`, appear at the same path, and all four come with HTTP status 400. General HTTP errors can also occur on this endpoint.